# Timeline: Anthropic's announcements about Claude for government, 2025 to 2026

Anthropic's Government resource page on claude.com collects articles and webinars on how public sector teams work with Claude. Its dated articles mark four steps in government access to Claude.

**April 2, 2025.** An article titled "Claude on Google Cloud's Vertex AI: FedRAMP High and IL2 Authorized" announced that Claude had been authorized for two classes of workload on Vertex AI, FedRAMP High and IL2. Anthropic said the authorization enabled federal agencies and defense organizations to use its models while meeting strict compliance requirements.

**July 7, 2026.** Anthropic published an article titled "Bringing Claude Code and Claude Cowork to government."

**September 30, 2026.** Anthropic announced that Claude for Government was generally available. The same article reported that two other products, Claude Code CLI (the command-line interface) and Claude for Microsoft 365, were also available, though at the early access stage.

**November 30, 2026.** An article on cyber defense announced that verified U.S. public sector security teams could use three models for that work: Claude Mythos 5.2, Opus 5.5 and Sonnet 5.5. The models were available in AWS GovCloud (US). The headline said that these verified defenders could now find and fix hidden vulnerabilities with Claude Mythos.

Two of the four articles named a cloud environment in their headlines. The April 2025 authorization concerned Google Cloud's Vertex AI, and the November 2026 cyber defense announcement concerned AWS GovCloud. The November 2026 access also carried a condition on who could use it, since it applied to security teams that were verified and part of the U.S. public sector.